`mcpPersistentAlwaysAllowEnabled` set to `false` gained two effects in Claude Desktop v6.28899.2 (2026-11-19). Claude now also asks again before it reads or acts on a private-network site saved for the built-in browser, although it can still open that site without asking. The value `false` also turns off "Allow for all tasks" on tools of a plugin's remote MCP (Model Context Protocol) server that Claude Code runs.